**Decision guide: does a free-text box make a Claude-based product promptable?**

Developers classifying a product on Claude Platform must decide whether it is a promptable or a non-promptable offering. A text box where end customers write in their own words does not decide the matter. A product can accept natural-language requests and remain non-promptable when its output is limited. Look at what the customer receives.

*The product returns only inventory.* In travel search, a customer describes a trip however they like and gets hotels or flights from your inventory. That is non-promptable, for the reason of limited output.

*The product returns catalog listings.* A retail shopping assistant that reads a shopper's description and shows matching listings from your catalog is also non-promptable through limited output. If Claude's unrestricted replies appear alongside those listings, the same assistant is promptable.

*The product returns checked answers from your sources.* An airline support assistant lets passengers phrase questions freely. It counts as non-promptable when it draws answers only from your flight data, your policies, and the passenger's bookings, checks every answer against those sources before display, and declines other requests.

*The product returns Claude's responses, passed through.* A model gateway, or resold API access, lets customers send prompts of their own and hands back what Claude says. That is promptable.

*The product returns whatever the customer's agents produce.* In an agent or app builder, customers write the instructions for agents of their own. That is promptable too.

In the first three cases, the developer's inventory, catalog, or sources bound the result. In the last two, the customer's own prompts or instructions determine it.